A compaction trigger of 90,000 tokens held every Claude Haiku 5.5 prompt below 100,000 tokens, the size above which that model's long context prices apply, in Anthropic's October 21, 2026 Messages API test. The largest prompt had 97,269 tokens. Compaction summarizes the conversation when a prompt reaches the trigger. At the 150,000-token default, each 45-request session had 15 replies and all 3 summaries with prompts over 100,000 tokens. User turns in the test added 10,000 tokens each.